# Who to contact after moving to Claude Desktop on 3P

Claude Desktop on 3P sends model inference through a provider that the organization configures, so support is split after a move from Claude Enterprise. The cloud provider handles the inference service. Anthropic handles the desktop app and the rollout, through three channels.

| Situation | Contact | Do this first |
|---|---|---|
| Inference service | Your cloud provider | |
| Installing or configuring Claude Desktop | Anthropic account team | Generate a diagnostic report, review it, and send the file |
| Claude Code CLI problem on a cloud provider | Anthropic account team | Run `/feedback` |
| Limited-availability models and grants | Anthropic account team | |
| Access program applications and linked cloud accounts | Verification Portal | |
| Nobody can sign in to claude.ai after an identity provider change | Anthropic Support | Write from an Owner's or Primary Owner's email address |
| Ending the Claude Enterprise plan | Anthropic account team | Confirm which domain and SSO settings the new deployment still relies on, before closing anything |
| Deleting the organization | Anthropic Support | Have the Primary Owner send the request |

Two of these routes involve files. The diagnostic report comes from Help > Troubleshooting > Generate Diagnostic Report in the app. It leaves out conversations, yet its log lines can quote text from a file, a message, or a tool's output, which is why the files need a review before they are sent. The `/feedback` command, when run on a cloud provider, only writes a local archive. That archive stays on the computer until someone sends it.